**I've run NetSuite integrations before. Does Claude for Manufacturing onboarding dump the whole metadata catalogue first? And if one of its queries errors out, does it decide that record type doesn't exist?**

No on both counts. The `onboarding` skill in Claude for Manufacturing tells Claude not to pull the full metadata catalogue, which on a real account runs past 100k characters and covers hundreds of custom record types. Claude is to check only the record types the plugin uses and state for each whether it is present or absent, along with its custom fields. When a query fails with a SuiteScript error, the instruction is to report that error together with the query that caused it and to mark the record type "not checked". A failed query is never recorded as "absent".